`/etc/claude/environment-secret` is the file in which the manual setup of a Claude Code self-hosted environment (public beta, Team and Enterprise plans) stores the environment secret for the runner, the process that executes sessions. Two shell commands create it, and using `/etc/claude` needs root:

```bash
mkdir -p /etc/claude
(umask 077 && cat > /etc/claude/environment-secret)
```

After the second command, paste the secret, press Enter, then press Ctrl-D. The command reads from the terminal, so the secret never lands in shell history. The `umask` set in the subshell leaves the file readable only by its owner.